Why does an agent need a user's preferences explained again each time a new session opens? In Claude Managed Agents, that is the default: a session cannot see anything the agent picked up in previous sessions. A developer who wants preferences or project background to carry forward has to put them somewhere that survives the end of a session. The feature built for this is the memory store (public beta), whose small text documents remain available from one session to the next once the store is attached.